**Can I widen what Claude Tag does with GitHub Actions by adding `api.github.com` as a custom connector with my personal token? My token has far more scope.**

That won't change anything. In a Claude Tag channel, Claude works on GitHub under its own identity, the Claude GitHub App, and that identity comes with a fixed set of GitHub Actions permissions. Claude's GitHub requests always act as the Claude GitHub App, so a custom connector for `api.github.com` carrying your token leaves those permissions as they were.

For example, Claude still can't send a `repository_dispatch` event or approve a workflow run that's waiting on approval, and both requests are refused with a `403`. The repository's grant level does matter: on a **Read-only** repository, Claude can read workflow runs but can't change them.